**Q: My `await foreach` over a Managed Agents event stream exited with no error and no final idle event. Does that mean the agent finished? If not, do I post my prompt again?**

No on both counts. In C#, a Claude Managed Agents (beta) stream can end or throw while the turn is still in progress, and a stalled stream shows up as `TaskCanceledException`. Never send the user message a second time. Open a fresh stream on the same session instead:

```csharp
using var stream = await client.Beta.Sessions.Events.WithRawResponse.StreamStreaming(session.ID);
```

`WithRawResponse` matters because plain `StreamStreaming` doesn't connect until you start reading it. A stream delivers only later events, so fill the gap by reading the session's status with `client.Beta.Sessions.Retrieve` and its history with `client.Beta.Sessions.Events.List`.